An accessibility-audit agent on Claude Fable 5.1 crawls a large online store over hundreds of rounds. Many page fetches are unrelated, and the developer wants them batched for the whole run. The current harness states that wish once, in the opening system prompt.

For long agent loops on Claude Fable 5.1, Anthropic advises repeating the delivery: after each round of tool results, send the parallel-calls instruction as a turn-scoped system message, meaning a system message scoped to that turn. The loop runs the tools, returns their results and adds the message every time. The instruction can draw on Anthropic's sample wording:

```text
If you intend to call multiple tools and there are no dependencies between the tool
calls, make all of the independent tool calls in parallel.
```

Keep the sample's other rules as well: calls whose parameters depend on earlier calls stay sequential, and parameters are never guessed.